**Q: Our research agent used to finish in a handful of turns. Now sessions on the Claude API go on and on, full of search results nobody needs anymore. Time to change something?**

Yes, you've reached the point where context editing is worth adding. A long agent loop can produce hundreds of intermediate results that helped when they arrived and are no longer needed, and each accumulated `tool_result` block consumes part of the context window.

Context editing removes those stale blocks from the history without restarting the conversation. The suggested trigger is what you describe: individual conversations running long enough that early results become irrelevant. For a high-volume agent it is the third step, after prompt caching on tool definitions and tool search.